**`ClaudeAgentOptions` for DBHub in the Python Claude Agent SDK**

`ClaudeAgentOptions` connects the DBHub MCP server in the Python Agent SDK through two fields. `mcp_servers` defines a server called `postgres` that `npx` launches with `--config dbhub.toml`, and `allowed_tools` permits that server's `execute_sql` tool. Writes are rejected because `dbhub.toml` sets `readonly = true`; without that setting, `execute_sql` runs any SQL the agent emits.

```python
from claude_agent_sdk import ClaudeAgentOptions

options = ClaudeAgentOptions(
    mcp_servers={
        "postgres": {
            "command": "npx",
            "args": ["-y", "@bytebase/dbhub", "--config", "dbhub.toml"],
        }
    },
    allowed_tools=["mcp__postgres__execute_sql"],
)
```